`inferenceMaxTokensPerWindow`, a limit setting in third-party (3P) deployments of Claude Desktop, changed how it counts in v19.9903.0 (2026-12-10). The count began including all output of each model call while Claude is working, and calls made by subagents were included too. As a result, people reach the limit sooner in long tasks.